**Limiting the damage from code run in a session**

Prompt injection, or any other route to running code in a Claude Code self-hosted session (public beta; Team and Enterprise plans), lets an attacker spend at your cost until the cloud credential stops being valid. Hardening keeps host credentials out of sessions, but one credential must stay, since Claude Code calls the model with it from inside. Stdio MCP servers, Claude Code hooks, and Claude's shell commands share the session's user and environment, so credential files and variables are open to them. Attach the narrowly scoped policy or role to an identity that can do nothing else. This is the Amazon Bedrock or Agent Platform credential.